**Q: I already use the Claude app every day. What does Claude Duet do differently?**

The difference lies in who starts the interaction. The Claude app waits until you open a chat, and then you work on something alongside Claude. Claude Duet, Anthropic's proactive agent in research preview, comes to you. Each morning it tells you what needs your attention. It takes on tasks that you hand it by message, and it reaches out when one of them is finished or needs your approval. The two share your Claude account, so Claude Duet uses your memory, skills and connectors.